A museum's audio-guide team wrote its own sync program for Claude Platform resources. It needs a hand-kept table saying which file describes which sort of resource, plus glue code for files that point at one another. It only runs on one laptop.

The `ant apply` command of Anthropic's `ant` CLI already covers this ground:

- **Layout:** each resource kind has a defined file layout.
- **Kind:** the command infers what kind of resource a file is, so the hand-kept table can go.
- **References:** files can refer to other files by path.
- **Lock file:** the command uses a file named `claude-lock.json`.
- **Automation:** a setup for CI (continuous integration) is documented, which moves the job off the laptop.

The team should reshape its files to the per-kind layout described in the `ant apply` docs on platform.claude.com, since the command works from that layout.